**Should I tune Claude's thinking before launch, or leave it alone?**

*I'm new to the Claude API and worried that untouched defaults mean I've skipped a step.*

Leave it alone at first. With adaptive thinking, Claude decides per request how much to reason, and by default it thinks as much as the request and the model's default effort level call for. Keep that default until your own tests show too much thinking or too little.

Four situations justify an adjustment:

1. Claude reasons at length on requests that don't need it.
2. A request that needed care gets a quick, shallow answer.
3. Only some turns of a conversation are hard.
4. The model you call answers without thinking unless you ask it to think.